An engineer building a network monitoring bot named her tools inconsistently: some say `Router`, others `router`. She wants Claude to find tools by matching text in a large catalog, and she plans to lowercase everything first so that nothing is missed.

That cleanup is unnecessary with the regex variant of the Claude API's tool search tool, which lets Claude look up tools on demand. Matching is case-insensitive, so one pattern covers both spellings. She declares it in `tools`:

```json
{"type": "tool_search_tool_regex_20251119", "name": "tool_search_tool_regex"}
```

With this variant, available on Claude 4.5 and later models, Claude writes Python `re.search()` patterns. It does not write natural language queries such as "find something that checks routers". Each pattern can be at most 200 characters long. Claude composes the pattern itself, and the search runs on Anthropic's servers.